At an architecture firm, staff leave Claude in the foreground when they walk away from their desks, and downloaded updates sit uninstalled. The IT lead, Henrik, had been sending reminder messages asking people to restart the app. The firm runs Claude Desktop as a third-party (3P) deployment.

Claude Desktop v18.57950.1 (2026-12-08) added a 3P configuration key for this, `autoUpdaterIdleRestartHours`. It sets how many hours a Claude window in front can hold back a downloaded update on an idle device. Claude shows a notification one minute before it restarts. If the key is unset, the hold lasts until the update force-installs, which matches the delay Henrik was seeing. He can set `autoUpdaterIdleRestartHours` to the number of hours that he is willing to let a front window postpone the restart on an idle machine.